**Silencing spans for one Claude API client in C#**

An application may trace most of its Anthropic C# SDK calls with OpenTelemetry while wanting one client to emit no spans. This is handled on the client itself, so the tracer provider subscribed to `com.anthropic.sdk.csharp*` can stay as it is. Create a separate client for the calls that should go without SDK spans:

```csharp
AnthropicClient client = new();
AnthropicClient quietClient = new() { OpenTelemetry = false };
```

The switch is the boolean assignment `OpenTelemetry = false` on `quietClient`.